**Most days I use Claude Code in VS Code, but I also open the terminal and the desktop app on the same laptop. Will I have to install my plugins three times over?**

No, once is enough if you choose user scope, the install option that enables a plugin for you in every project on the machine. On a single computer, the Claude Code terminal, the desktop app's local sessions, and the VS Code extension all read the same settings files. A plugin you install at user scope from any one of the three is therefore available in the other two. The sharing applies to one computer, and for the desktop app it covers local sessions.